`sandbox.network.deniedDomains` in Claude Code needs two entries to block a domain and its subdomains for sandboxed commands: the exact host and a wildcard. An entry for `bitbucket.org` by itself doesn't block `ssh.bitbucket.org`, Bitbucket Cloud's SSH host. A trailing dot, which marks a fully qualified domain name, changes nothing, so `example.com.` blocks the same connections as `example.com`.

```json
{
  "sandbox": {
    "network": {
      "deniedDomains": ["bitbucket.org", "*.bitbucket.org"]
    }
  }
}
```